**Q: We've got our Claude organization and our Claude Console organization sharing one SSO setup, which is great. But not everyone should land in both, and people need different roles. How do we steer that?**

Enable group mappings. Organizations that share single sign-on (SSO) do so through a parent organization, the entity that stores the SSO settings for all linked Claude and Console organizations. Group mappings give you control over two things within that structure: which users get provisioned to which organizations under the parent, and which roles they are provisioned with. The related work of configuring groups and assigning users to them is done in your Identity Provider (IdP).